To be authenticated under the owner email address entered while setting up an Anthropic organization for Claude Platform on AWS, you may need one extra click. The emailed setup link does not always lead straight to the organization details form. If it opens a page titled "Signed in as a different account" instead, the control that signs you in again with the address you supplied is **Log out and continue**.